**Q: Google let me save my Claude Tag provider with no attribute condition. Since the issuer is set to Anthropic, only our company's Claude can get in, right?**

That's not the case. Every Claude Tag organization's tokens come from the same issuer, `https://identity.anthropic.com/agents`. Without an attribute condition, agents of every other Claude Tag organization can authenticate to your workload identity pool. Google doesn't require the condition, and nothing checks it for you.

A condition on `assertion.sub` is the subject check that every Claude Tag connection type needs. At minimum, restrict the provider to your organization:

```text
assertion.sub.startsWith("wimse://identity.anthropic.com/org/<your organization ID>/agent/")
```

Listing exact agent subjects with `assertion.sub == "<full subject>"` is stronger still.